To tidy up before a team review, a developer at a solar-panel monitoring startup wants to reset several security sign-offs in claude.ai and redo them later. He expects the long explanations attached to them to survive, or at least to be recoverable by an Owner.

They won't be. On the Security posture page, clearing an attestation deletes its comment, and the deletion cannot be undone. It makes no difference who performs the clear: the result is the same for an **Owner**, a **Primary owner**, a member whose custom role has **Owner access**, or a member with **Can manage**. Those are the members able to clear, since **Can view** allows only seeing the page.

If the wording of a comment matters to the team, he should copy it somewhere else before clearing the attestation.